**New to the browser toolset in Anthropic's Python SDK. What controls whether the model can upload files to a website, and is it risky?**

The `file_policy` option controls it, and the risk is real. `file_upload`, the member tool of `browser_toolset_20260801` for uploads, lets the page the model is browsing read files from the machine that hosts the browser. You have two safe choices: pass a `file_policy`, or keep `file_upload` turned off.

The option takes a `BetaFilePolicy`. The SDK ships one implementation, `BetaLocalFilePolicy`. With no `file_policy` set, uploads are refused and download paths remain hidden.

`file_upload` is also off until you enable it in the `configs` option, and enabling it requires a `confirm` approval callback.